`ExpiresInSeconds` is a field of `anthropic.FileUploadParams` in the Anthropic Go SDK that sets when a file uploaded to the Claude Files API expires. The value is a whole number of seconds, measured from the upload. It can be as low as 3,600 (1 hour) and as high as 7,776,000 (90 days). The upload goes through `client.Files` on SDK 1.65.0 or later with no beta header.

```go
// report is an open file
params := anthropic.FileUploadParams{
    File:             anthropic.File(report, "report.pdf", "application/pdf"),
    ExpiresInSeconds: anthropic.Int(86400),
}
```